**I archived a few vaults in Claude Managed Agents and now my list call doesn't return them. Are they gone? Also, what order do results come back in?**

They still exist. In Claude Managed Agents (beta), a vault is the collection of third-party credentials tied to one end user, and the list operations for both vaults and credentials leave archived records out unless you ask for them. Pass `include_archived=true` on the list request and the archived vaults or credentials appear alongside the active ones.

As for ordering, results come newest first. They are also paginated, so a single response may not hold everything, and you should keep paging when you need the complete set.